**Q: Which engagement states do I need to handle in Zoom Contact Center?**

The `build-zoom-contact-center-app` skill lists four engagement state changes for a Zoom Contact Center integration to handle: `start`, `hold`, `resume` and `end`. The same lifecycle step also calls for handling context switching.

This skill is the Contact Center reference in the partner-built Zoom plugin of the anthropics/knowledge-work-plugins repository. State handling is step six of its seven-step common lifecycle. It comes after the flow has been started with `fetchUI`, `startVideo` or the web SDK open/show path, and before the last step, in which the integration ends the flow and releases its resources.